**Doing cleanup after unlinking a few customers. Should I hold on to their OAuth tokens in case they return?**

There's no reason to. Once you unlink a customer in Linked billing, a feature of the Claude Platform OAuth beta, the OAuth tokens of that connection stop working, and you can delete them from your secret store.

The customer's user profile, the `uprof_…` record in your organization that you created to link them, is a different matter. Unlinking doesn't delete it. The profile stays in your organization and shows as **Unlinked** in the Claude Console. It's also the profile you use if the customer comes back and approves your app again.